While iterating on an app that calls Claude through Apple's Foundation Models framework, you can pass a workspace-scoped Developer API key straight to the model. The beta Swift package Claude for Foundation Models offers this as the `.apiKey` auth mode, written `ClaudeLanguageModel(name: .sonnet5, auth: .apiKey("YOUR_API_KEY"))`. Do not release a build configured this way: the key can be pulled out of the app, and the resulting usage is charged to your account. Shipping apps use App Attest or a proxy instead.